To check whether a project's impact case is sound, a scientist can look for a MEDIUM-HIGH score on at least one of its two evaluation axes and a clearly stated optimization function, the measure used to judge success. The framework should fit the project type, key stakeholders should be aligned, communication should plainly signal the framework, and the work should be benchmarked against comparable projects. These are the "good shape indicators" of the Optimization Function Selection skill in the bio-research plugin, from Anthropic's knowledge-work-plugins repository.